**Q: Our remote MCP server is hosted on our own company domain. For the MCP Registry, should I just log in with GitHub, or is there a reason to pick something else?**

Consider DNS or HTTP authentication when the remote URL is on a domain you control. With either method, the server name reflects that domain. A server named `com.example/acme-analytics` with the URL `https://analytics.example.com/mcp` lets users see that the name and the URL belong to the same publisher.

GitHub authentication gives you a name like `io.github.my-username/weather`, which proves control of a GitHub account and not of your domain. Whichever method you choose, the MCP Registry (currently in preview) verifies only the namespace in the name and does not verify control of the remote URL.